**Q: We resumed an agent session on a second host. The main conversation came back fine, but the subagent history didn't. What are we missing?**

Check whether your adapter implements `listSubkeys` (`list_subkeys` in Python). When the Claude Agent SDK resumes a session from a `SessionStore`, the adapter that mirrors transcripts to your backend, it writes the stored transcript into a temporary config directory for the subprocess. To restore the subagent files as well, it calls `listSubkeys`.

That method is optional in the interface, so an adapter with just `append` and `load` can still resume a session. Without it, however, the SDK materializes only the main transcript, which matches what you are seeing. Implement the method so that resume can bring the subagent transcripts back.